The Firebase plugin for Claude Code works with two Firebase databases. For Firestore, it supports three document operations: get, delete and query. For Firebase Realtime Database, it supports read and write operations. Both sets of operations are among the key capabilities given on the plugin's page in the Claude plugin marketplace.